**The retail and travel verticals of Claude Commerce Agents**

`examples/retail/` in Anthropic's commerce-agents repository is a demo for the fictional company ACME. Its customer storefront shows search, comparison, plans, cart, checkout and memory over the built-in components, and its staff portal shows a digest, staged restocks and listing fixes, and an analysis delegate over a SQL view. `examples/travel/`, for the fictional ACME Travel, gives the storefront date-bound inventory and a `present_itinerary` extension, while its portal offers an occupancy calendar and date-window rate moves.